Wei keeps the books for his family's print shop in QuickBooks and has never used Gusto. He assumes that rules out getting help preparing this week's wages.

The plan-payroll skill in Anthropic's Small Business plugin says a missing payroll connector is not a blocker. The validated run sheet, a person-by-person sheet the owner keys in manually, is a designed path and counts as a complete outcome.

Before concluding that no payroll source exists, Claude is told to check for QuickBooks Payroll, since a business on QuickBooks often has it without having Gusto. If Wei's shop has QuickBooks Payroll connected, the connector can read payroll data but has no write for staging a run, so he still ends with the validated run sheet. With no payroll system connected at all, the deliverable is also a run sheet for manual entry.